A logistics coordinator copies shipment numbers between two desktop programs each morning. Before asking her IT colleague to set up an AI agent, she lists what it would need: a way to type and click, a way to handle the two program windows, and a way to check what is currently on screen.

Windows-MCP, an MCP server that lets Claude interact with Windows OS, groups these abilities in what its listing calls a "Rich Toolset for UI Automation." The toolset includes tools for keyboard and mouse control, tools for window management, and tools for capturing window or UI state, meaning the current condition of a window or its interface elements. Each item on the coordinator's list corresponds to one of those three groups: input, windows and a view of the present state.